**Q: Batch finished, some refusals in it. Rerun the whole thing on another model?**

There's no need to resubmit everything. The pattern for refusals in batch processing on Claude Platform targets only the affected requests. Go through the first batch's results and find the requests that were refused. Then send those requests to another model in a second batch. If a batch of product descriptions comes back with a handful of refusals, for instance, the second batch holds that handful and names a different model. Anthropic's example "Retrying refused batch requests" shows this two-batch approach, from locating the refused requests in the results to submitting them to the other model.